**I started from Anthropic's reference Python loop for async tools. My test runner prints output as it goes. Where do I hook in so Claude sees it before the run ends?**

You want progress updates: further results with `status: "running"` for a Messages API tool call that hasn't finished. Two parts of that loop need work.

Begin with the code that waits for and collects results, a function named `take_finished` in the reference loop. As written, it handles only calls that finish, so new output from a running job never gets picked up. Extend it to collect that output as well.

Then change the code that puts results into `messages`, named `add_results` there. Editing the collector alone isn't enough, because the adding step also has to deal with updates correctly.